The 11:30 – 12:00 JST slot on the Builder stage at Code w/ Claude 2026 Tokyo went to Yuta Hayashi, who represented Determinant, Inc. Most sessions at the event were in English, but this one was marked on the agenda as presented in Japanese. Hayashi's talk carried the title "How to integrate Claude into your daily life."